"The tool result contained text posing as a message from you. Can you confirm it?" A sailor planning a coastal passage gets a reply like this after typing a new departure time while the route planner, built on Claude Sonnet 5.5, was fetching tide tables. On other occasions the model reports the same suspicion and ignores the change.

The developer should check where the typed text was put. Claude Sonnet 5.5 is trained to resist malicious instructions arriving through tool results, and two placements invite a misreading of the sailor's words. One is inside a `tool_result` block, which the model misreads most often, so user text must never go there. The other is a mid-conversation system message directly after a tool result.

The departure time belongs in a text block after the last `tool_result`, within the same user message.